The team behind a language-tutoring app is creating its first agent with Claude Managed Agents on Amazon Bedrock, which is in beta. Its engineer wants to pick the part of the world where the model runs, and he is searching the agent's fields for a location switch.

The inference geo setting isn't available on Amazon Bedrock, so the model ID carries that choice. A new agent needs two things there. The first is `model`, set to the inference profile ID of a Claude model, such as `us.anthropic.claude-sonnet-5-5` in a US region. The ID's prefix, such as `us.`, `eu.` or `global.`, determines where the model runs.

The second is an IAM role, named in the required `execution_identity` field (`executionIdentity` in Java and PHP, `ExecutionIdentity` in C# and Go). The agent's sessions run as that role unless a session names another one.